**Q: Is there a way to make Claude Code's auto mode refuse certain actions no matter what, even when the user clearly asked for them?**

Yes. Claude Code 2.1.136 added the `settings.autoMode.hard_deny` setting for that purpose. Auto mode uses a classifier to evaluate actions, and the classifier rules you place under `hard_deny` block unconditionally. Two things that might otherwise let an action through have no effect on these rules. The first is user intent, so a user wanting the action does not lift the block. The second is allow exceptions, so a matching exception does not lift it either. If you want a rule to hold regardless of both, `settings.autoMode.hard_deny` is where it belongs.